**Q: Where does Claude Desktop on 3P save its refresh token after a brokered Entra sign-in?**

It doesn't save one. When you sign in through the OS identity broker (Web Account Manager on Windows, or Intune Company Portal with the Microsoft Enterprise SSO plug-in on macOS), the broker holds the credential. It renews that credential silently from the device's primary refresh token. All that Claude Desktop keeps is a reference to the signed-in account.

The exception is a sign-in that falls back to the browser. For gateway and Amazon Bedrock sign-in, that can happen if an administrator sets `"browserFallback": true` on Claude Desktop 19.28495.1 or later. After such a fallback, the app stores any refresh token that Entra ID returns.